**I inherited a grader for a Claude-powered duplicate-ticket detector. Most tickets have no duplicate. What should I look at first?**

Look at how the grader treats two outcomes that resemble each other: the model saying "this ticket has no duplicate" and the model producing no usable answer. The first is an asserted negative. It is a real answer and can be correct, just as "no vulnerabilities found" is a real answer from a security scanner. The second covers responses that are empty, crashed, truncated or unparseable, and none of those is an answer. Read the grader's code and confirm that the two get different labels. The same check applies to any detection, classification or retrieval eval in which "none" is a valid answer.